Each time Claude answers, a car-repair troubleshooting assistant pulls out the words with `message.text()` and stores only that string as the next turn of history. The Rust team has just enabled a beta setting for long conversations and wonders whether this habit still works.

It loses something. With compaction, a beta context management feature, a reply can contain compaction blocks, and `message.text()` doesn't keep them. In the Claude API Rust SDK (in beta), append the whole reply instead:

```rust
use anthropic::types::beta::messages::{
    BetaCompact20260112Edit, BetaContextManagementConfig, BetaMessageParam, MessageCreateParams,
};

let mut params = MessageCreateParams::new("claude-opus-5-6", [BetaMessageParam::user("My brakes squeal")], 16000)
    .add_beta("compact-2026-01-12")
    .context_management(BetaContextManagementConfig::new().add_edit(BetaCompact20260112Edit::new()));
let message = client.beta().messages().create(&params).await?;
params = params.add_message(message);
```

Declaring `let mut params` allows the reassignment, and sending `&params` by reference leaves it available afterward. Don't add a reply that is empty, refused or cut off in a tool call.